**Q: `POST /v1/user_profiles/{id}/unlink` gave me a 503. I take it nothing was unlinked?**

Don't assume so. For Linked billing in the Claude Platform OAuth beta, a `503` from the Claude API's unlink endpoint means that the job may be partly done, with only some of the customer's connections ended.

To finish it, take each `connection_id` that you had stored before the failed call and send a revocation request for it to `auth.claude.com`. There's no time limit on this recovery. It ends whatever remains, and it leaves alone any connection that the customer created after the failure.